**Session budgets in Claude Managed Agents**

An agent left running without supervision has nothing that tells it when it has cost enough. A research job equipped with web search may wander into another hundred fetches, and a coding loop may keep retrying a flaky test until morning. Without a ceiling, the operator learns the total from the invoice. Claude Managed Agents, available under the `managed-agents-2026-04-01` beta header, addresses this with the session budget: an enforced spend cap on one session.

The mechanism is a running total. You choose a maximum list cost when creating the session, and the platform then adds up model token cost, valued at public list prices, for every thread the session contains. Subagent threads are part of that sum. List price is used even when an organization has negotiated a discount. This has two consequences: the cap fires at or before the point where the actual charge reaches that figure, and anyone can reproduce the tracked number from `session.usage` and the public rate card.

Once the total reaches the cap, the session goes idle and reports the stop reason `budget_reached`. That state is a pause and should not be read as a failure. The session keeps its files, its tool state and its conversation, its usage figures cover everything spent up to that point, and no step has to be run again. Raising the cap lets the agent continue from the place where it stopped.